# Troubleshooting: a list result has the wrong pagination type

**Symptom.** Go code that uses Anthropic's SDK (anthropic-sdk-go) fails to compile with a type mismatch when the result of a `List` call is assigned or passed to a helper:

```go
var page *pagination.PageCursor[anthropic.BetaModelInfo]
page, err = client.Beta.Models.List(ctx, params) // mismatch
```

**Cause.** The SDK's list methods do not all return the same generic type. Some return `*pagination.Page[...]` and others return `*pagination.PageCursor[...]`. The beta model list belongs to the first group.

**Fix.** Match the declaration to the method.

| Method | Params type | Request | Result |
|---|---|---|---|
| `client.Beta.Models.List` | `anthropic.BetaModelListParams` | GET /v1/models | `*pagination.Page[anthropic.BetaModelInfo]` |
| `client.Beta.Messages.Batches.List` | `anthropic.BetaMessageBatchListParams` | GET /v1/messages/batches | `*pagination.Page[anthropic.BetaMessageBatch]` |
| `client.Organization.TelemetryDestinations.List` | `anthropic.OrganizationTelemetryDestinationListParams` | GET /v1/organizations/telemetry_destinations | `*pagination.PageCursor[anthropic.TelemetryDestination]` |
| `client.Organization.Academy.Enrollments.List` | `anthropic.OrganizationAcademyEnrollmentListParams` | GET /v1/organizations/academy/enrollments | `*pagination.PageCursor[anthropic.AcademyEnrollment]` |

`client.Beta.Agents.List` and the workspace list of a telemetry destination also return `PageCursor`.

**Related checks.** Methods that handle one item return it directly, with no pagination wrapper. `client.Beta.Models.Get` (GET /v1/models/{model_id}) gives a `*anthropic.BetaModelInfo`. For beta message batches, `New` (POST /v1/messages/batches) and `Get` (GET /v1/messages/batches/{message_batch_id}) each give a `*anthropic.BetaMessageBatch`. `client.Organization.TelemetryDestinations.New` posts an `anthropic.OrganizationTelemetryDestinationNewParams` to /v1/organizations/telemetry_destinations and gives a `*anthropic.TelemetryDestination`. Academy enrollments have no single-item method to fall back on, because `List` is their only method.